`rbac_group_ids[]` filters `GET /v1/organizations/analytics/user_cost_report`, the legacy Claude Enterprise per-user cost report, to usage attributed to specific RBAC groups. It accepts up to 100 values, written either as tagged IDs of the form `rbac_group_...` or as bare group UUIDs. A row matches when the user belonged to any of the listed groups on the UTC day the usage occurred. Usage that has no group attribution never matches.